A support team's agent works in a desktop mail client, and the developer wants to pause only when Claude clicks Send. Her approval function sees a `left_click` and a point, with no hint of which button is there.

In the beta computer toolset of Anthropic's Python and TypeScript SDKs, `confirm`, the callable that approves or refuses calls, gets the tool and its input but never the screen. A click's effect can't be worked out from those. Choose which tools need approval according to the applications Claude can reach. This Python version approves the tools with no desktop effect and asks about the rest through your own `ask_user()`:

```python
from anthropic.tools.computer import BetaComputerConfirmContext

def confirm(context: BetaComputerConfirmContext) -> bool:
    if context.member in {"screenshot", "zoom", "cursor_position", "wait"}:
        return True
    return ask_user(f'Allow the "{context.member}" tool?')
```

`context.member` holds the tool's name.